`TaskCreated` and `TaskCompleted` are Claude Code hook events for the two ends of a task. `TaskCreated` fires when a task is being created via `TaskCreate`. `TaskCompleted` fires when a task is being marked as completed. Both belong to the agentic loop, and a hook registered on either is a user-defined handler that Claude Code executes automatically.